How does an MCP server know whether to record OpenTelemetry spans for a call from the Claude API? It can read the sampling choice that the original request made. The API forwards trace context whenever the request had a W3C trace header or a destination receives its spans, and an off sampled flag stays off rather than blocking the forwarding. The server finds this in the `traceparent` inside `params._meta`.